The seven platforms that offer fallback credit, the Messages API beta that lowers the cost of retrying a refused request on another Claude model, divide into a four-header group and a two-header group.

| Valid beta headers | Platforms |
| --- | --- |
| `fallback-credit-2026-07-01`, `server-side-fallback-2026-07-01`, `fallback-credit-2026-06-01`, `server-side-fallback-2026-06-01` | Claude API, Claude Platform on AWS, Claude Models on Google Cloud (Anthropic managed), Microsoft Foundry |
| `fallback-credit-2026-07-01`, `fallback-credit-2026-06-01` | Amazon Bedrock, Amazon Bedrock (bedrock-runtime), Claude Models on Google Cloud (Google managed) |

The headers in a row are alternatives, so one of them is enough.